The claude-md-improver skill, from Anthropic's CLAUDE.md Management plugin, has a user tip called "Actionable commands". It advises that all commands documented in a CLAUDE.md file, the project context file for Claude Code, should be copy-paste ready. The skill's own sample update adds commands of this kind under a Quick Start heading:

```bash
npm install
npm run dev  # Start development server on port 3000
```